**Commas between scopes? And is `offline_access` worth adding?**

*First time doing OAuth for an MCP tunnel connector in Claude Enterprise. My draft for the scopes box is `openid,docs:read,docs:write`. A colleague mentioned `offline_access`, and I don't know whether we want it.*

Swap the commas for spaces. **Requested scopes** in Tunnel OAuth configuration is a space-separated list of the scopes that Claude asks for when a member signs in.

For `offline_access`, check the authorization server's metadata. If the scope is listed there, add it, because it's what lets members stay connected. Your draft would then read:

```
openid docs:read docs:write offline_access
```

Under dynamic client registration, each scope you enter must also be among those that Claude registers. Settle the list first, since the values are fixed once the connector is added.